**Decision guide: matching a writing task to the ux-copy skill's guidance**

Anthropic's Design plugin includes ux-copy, a skill for writing or reviewing interface text. It applies when someone says "write copy for", "what should this button say?" or "review this error message". It also applies when the task is naming a call to action (CTA), wording a confirmation dialog, filling an empty state or writing onboarding text. The questions below lead to the skill's guidance for several common situations.

**Is the user about to confirm an action?** Name the action in the question, so that the dialog reads "Delete 3 files?" and not "Are you sure?". Describe the consequences, as in "This can't be undone". Put the action on the buttons too, using "Delete files" / "Keep files" in place of "OK" / "Cancel".

**Does the screen have nothing to show?** Write an empty state that covers what this is, why it's empty and how to start. The skill's example is: "No projects yet. Create your first project to start collaborating with your team."

**Is the user new to the product?** Onboarding copy should use progressive disclosure, introducing one concept at a time.

**Is the user waiting for something to load?** The text of a loading state has two jobs, which are to set expectations and to reduce anxiety.

**Is the element a tooltip?** The skill asks that it be concise and helpful, and that it never be obvious.